**Quick one: in which EFS data types does our prompt text show up, and in what form?**

Two of the three contain it. Enterprise Frontier Safeguards (EFS, in beta) divides data for customer-owned storage like this:

- **Sealed Safety Data** holds prompts and responses together with model reasoning, all encrypted in Anthropic's format. Your team can't read it.
- **Transcripts** hold prompts and responses in a form your team can read.
- **Safety Correspondence**, which is Safety Cases, Safety Notices, and your Safety Case Responses, never contains prompts or responses.

When someone on your team needs to read what was sent to Claude and what came back, the Transcript is the place to look.